# Design note: choosing a version scheme for a Claude Code plugin

**Context.** Deciding how to version is one of six tasks before a Claude Code plugin's first release. The other five are picking a permanent name, validating, installing from a local marketplace, filling in user-visible metadata, and running the eval suite where there is one. The version choice affects both updates and CI.

**Option A: explicit version.** Set `version` in `plugin.json`, the plugin's manifest, and increment it on every release. The risk is a forgotten bump. If commits go out while `version` stays the same, users who added the marketplace (the JSON catalog listing the plugin) from its repository stay on the old copy, and `claude plugin update` tells them `<name> is already at the latest version (1.0.0).`

**Option B: commit SHA.** Omit `version`, and Claude Code uses the commit SHA instead. This option applies to a git-hosted marketplace.

**Effect on validation.** The release check is:

```bash
claude plugin validate --strict ./your-plugin
```

A clean result reads `✔ Validation passed`. The `--strict` flag is meant to stay in CI, where it makes warnings fail the run with exit code 1. An unknown manifest field is one such warning, and a missing `version` is another.

| Scheme | Each release | `--strict` |
| :- | :- | :- |
| Option A | Increment `version` | Keep it in CI |
| Option B | No `version` field to change | Drop it |

**Routine after the first release.** Under either option, every later release gets three checks: the version, validation, and confirmation that the new version loads.